A parent-company match on Anthropic's zero data retention (ZDR) eligibility list applies to the parent and doesn't extend to related entities, unless Anthropic confirms in writing that it does. A company on Claude Platform therefore checks every legal entity among its customers ("end customers") separately. That rule includes subsidiaries, and it includes government agencies.